# Bug report: clicks land in the wrong place when both tools are declared

**Setup.** A hypothetical application sends Messages API requests to `claude-opus-5-6` with three kinds of entry in `tools`: the browser use tool (`browser_toolset_20260801`), a computer use tool version that the model accepts, and several custom tools. This combination is supported. Browser use can sit beside any computer use version the model accepts, as well as custom and other Anthropic-provided tools.

**Symptom.** Browser clicks miss their targets, and some browser screenshot requests come back with an image of the whole desktop.

**Cause 1: routing on `name` alone.** The application's router looked only at the member name. The browser toolset has a `screenshot` member, and a computer toolset member or custom tool is permitted to use that same name. The field that separates them is `toolset_name`, which is `"browser"` on browser member calls.

**Cause 2: one shared coordinate handler.** Misrouted calls reached the desktop handler, which read their numbers as positions on the desktop screenshot. The two tools work independently and measure from different surfaces:

| Tool | Coordinates are pixels of |
| --- | --- |
| Browser use | the browser viewport |
| Computer use | the desktop screenshot |

**Fix.** Route on `toolset_name` first, then on `name`, and apply each call's coordinates to the surface belonging to its own tool.

**Workarounds rejected.** One proposal was to wrap the browser logic in an extra custom tool called `browser`. No other entry in the request can take that name. Another was to declare a second browser toolset entry with different settings, but a request is limited to one such entry.